**Q: I've used Claude Code for a while but have never set up a routine. My recollection is that the Code with Claude session on proactive agent workflows pointed to /schedule as the way to make the first one. Is that right?**

Yes. The description of the Code with Claude session on building a proactive agent workflow with Claude Code names that command:

```
/schedule
```

It told attendees that they would "leave one /schedule command away from your first," where "first" means a first routine. In the same description, routines are what turn Claude Code into a proactive teammate that reads a developer's repository and opens a pull request before the developer has opened their laptop.